**One word, then a punctuation mark: how many events make a block?**

Even a six-character reply like "Hello!" can reach a streaming client of the Claude Messages API in more than one piece. At `index` 0, the first piece may be `{"type": "text_delta", "text": "Hello"}` and the second `{"type": "text_delta", "text": "!"}`. A block has at least one such piece and may have many, each inside a `content_block_delta` event. The client knows where the block begins from a `content_block_start` event and where it finishes from a `content_block_stop` event.